**`async()` on `AnthropicClient`**

`async()` switches the Anthropic Java SDK's default client, `AnthropicClient`, from synchronous to asynchronous execution. Placed before `messages()`, it makes the Claude API call return a `CompletableFuture<Message>`, a Java object that holds the result once the call completes, in place of a `Message`.

```java
AnthropicClient client = AnthropicOkHttpClient.fromEnv();

MessageCreateParams params = MessageCreateParams.builder()
    .maxTokens(1024L)
    .addUserMessage("Hello, Claude")
    .model(Model.CLAUDE_OPUS_5_6)
    .build();

CompletableFuture<Message> message = client.async().messages().create(params);
```